**Authenticating a Managed Agents session request on Google Cloud**

Calls to `api.anthropic.com` and calls to Google Cloud (Anthropic managed) both use an `Authorization: Bearer` header when creating a Claude Managed Agents session through the beta Create Session endpoint, but the token differs. Anthropic's host takes `$ANTHROPIC_API_KEY`, while `claude.googleapis.com` takes a Google Cloud access token. In curl, that token is generated inline with `-H "Authorization: Bearer $(gcloud auth application-default print-access-token)"`, so the command behind it is `gcloud auth application-default print-access-token`.